**Can I use a file path like `reports/q3.txt` as the ID for each item in a Claude batch?**

That value won't fit the rules, because slashes and periods aren't permitted. In the Message Batches API, each request in a batch is identified by its `custom_id`, which must be unique, run from 1 to 64 characters, and use only alphanumeric characters, hyphens and underscores. The pattern is `^[a-zA-Z0-9_-]{1,64}$`.

Something like `reports_q3_txt` works. You can check candidates in Python before submitting:

```python
import re

pattern = re.compile(r"^[a-zA-Z0-9_-]{1,64}$")
print(bool(pattern.match("reports_q3_txt")))  # True
print(bool(pattern.match("reports/q3.txt")))  # False
```

When you sanitize or shorten names this way, confirm that two different paths don't collapse into the same `custom_id`.